A real-estate agency wants virtual viewings in which the Zoom call occupies one side of the page and the floor plan occupies the other. Ingrid, their web developer, must pick the option that does not take over the whole page.

The Zoom Meeting SDK for Web offers two. Client View renders a full-page UI in an automatic container, `#zmmtg-root`. Component View renders an embeddable UI inside a custom element that the developer chooses. This comparison comes from the Component View skill in the partner-built Zoom plugin for Claude (anthropics/knowledge-work-plugins), which describes Component View as best for custom layouts and React/Vue/Angular apps.

Component View fits Ingrid's layout. She passes her own element as `zoomAppRoot`:

```javascript
import ZoomMtgEmbedded from '@zoom/meetingsdk/embedded';

const client = ZoomMtgEmbedded.createClient();
const meetingSDKElement = document.getElementById('meetingSDKElement');

await client.init({
  zoomAppRoot: meetingSDKElement,
  language: 'en-US',
});
```